The `description` values in your Claude API tool definitions are the thing to improve when Claude makes an invalid tool call, for example one with required parameters missing. Such a call usually signals that there wasn't enough information to use the tool correctly. During development, the best approach is to make the descriptions more detailed and then try the request again.